**Leaving some members out of unified Claude**

Suppose an organization turns on unified Claude, which runs conversation-started tasks in the cloud, but wants a few members to stay on Cowork (local mode) in Claude Desktop. Those members must not get **Chat and Cowork unified** from any role, and they must still get Cowork. Roles set to **All generally available** or **All capabilities** fail the test, because both bring the unified capability with them. The arrangement that works is a member role of **Custom**, with all of the member's custom roles including Cowork and omitting **Chat and Cowork unified**.